**Q: Am I right that in Claude Cowork an admin can block deletes in a connector without disabling the whole connector?**

You are. In Claude Enterprise Chat and Claude Cowork, admins can restrict which actions are available within each connector, org-wide and per role: drafting docs but never automatically sending them, or reads and searches but never deletes. Anthropic Deputy CISO Jason Clinton writes in "Zero risk isn't the job: a CISO's guide to agentic AI" that an agent "will never attempt an action that isn't in its tool list." He adds a warning that Claude in Chrome and Claude Code enable more degrees of freedom and are riskier if not governed well. An agent could use an engineer's browser, or their command line CSP (cloud service provider) tool, to delete a production resource.